# What Claude Desktop did unprompted, and what waited for the user (October 2026 releases)

**Did automatically imported Cowork memory need approval?**
It did not. From v2.31226.0 (2026-10-08), `claudeAiImport.automatic3pImport`, which brings material to a computer's new organization in third-party (3P) deployments, put Cowork memory and global instructions into use at once. Scheduled tasks, plugins and skills kept the on or off state they had. The behavior could also reach computers that had moved under an earlier release, at their first launch on v2.31226.0.

**Was anything in that import held back?**
One thing was: the instructions of a brought-over project. New tasks did not use them until the user accepted them.

**Did Settings > Import start local MCP servers by itself?**
No. Where importing the computer's third-party history was on, v2.31226.0 added skills and local MCP servers to Settings > Import. The user had to confirm each server's command and settings before it could be added and started. Skills saved in Claude (third-party) uploaded to the user's own skills automatically.

**Did an interrupted Code task over SSH continue on its own?**
Version 2.31226.0 stopped that. Resuming meant selecting the session in the sidebar. A stopped task showed a message with Try again instead of nothing to press, and a task dropped when the host's sign-in expired while the app was closed said so.

**Could the Microsoft 365 connector skip the account picker?**
On Windows in third-party deployments it could, from v2.26454.0 (2026-10-06). With `microsoftAuthDefaultAccount` set to `enabled`, Connect signed in with the work account already signed in to Windows. The default was `disabled`. That release also gave the connector a line showing the signed-in account and a "Use a different account" button.